Handing coding work to Claude straight from a web browser became possible for Pro and Max users on October 20, 2025. On that date Anthropic announced the feature that provided it, releasing it in beta as a research preview. The launch name was Claude Code on the web; the same feature has since become known as cloud sessions.